A general counsel at a retailer learns that an attorney on her team is feeding hundreds of emails into an AI-assisted review, and she wants to know how it chooses which ones deserve attention. In Anthropic's claude-for-legal repository, the employment-legal plugin's internal-investigation skill answers with seven written pull criteria that Claude is told to apply to every document batch. Meeting any single criterion is enough for a document to be surfaced, meaning it is added to the investigation log as an entry.

The seventh criterion works differently: a document that accounts mentioned but that has not yet turned up becomes an evidentiary gap, not a surfaced document. She should also expect some items that prove unimportant. The criteria are intentionally set to pull slightly aggressively, on the skill's reasoning that "it is better to surface a false positive than to miss a significant item."